**I'm guessing a "design philosophy" in the canvas-design skill is basically a block of copy that gets printed on the poster. Is that right?**

No. Anthropic's canvas-design skill defines a design philosophy as an aesthetic worldview that is then expressed through design. Under its essential principles, ideas are meant to come across through space, form, color and composition rather than through paragraphs. As for words in the artwork, the philosophy Claude writes must always stress that text is sparse, limited to what is essential, never lengthy, and integrated as a visual element. The philosophy guides how the piece looks, and the finished work carries very little writing.